**Q: Our Claude Managed Agents setup keeps growing, and nobody can tell who changed what. Can agent definitions live in git like the rest of our code?**

Yes. The `ant` CLI, the command-line tool for the Claude API, has a command named `ant apply` for managing resources as code. It lets you keep agents, environments, and other Claude Managed Agents resources as files in your repository, where they are version-controlled along with everything else. An agent might be defined in a file such as `./agents/summarizer.md`. After you run `ant apply`, the IDs of the applied resources are available in `claude-lock.json`, and you can pass those IDs to other `ant` commands, such as the one that starts a session.